**Q: I'm new to the customer support world. What problems is Amazon Q in Connect actually trying to fix?**

Amazon Q in Connect, the Claude-powered assistant from Amazon Connect, addresses two challenges that Anthropic's case study calls fundamental to customer service. One concerns agents: how to help them handle complex support requests efficiently while maintaining quality. The other concerns end-customers: how to give them immediate answers without long wait times. The case study says that support teams face mounting pressure, and it shows how the two problems meet. Agents spend significant time searching through documentation and disparate applications, and customers wait for answers while that search goes on.